Saving a short note into a Claude API memory store from the shell takes one curl command with a JSON body that gives the text and its path:

```bash
curl https://api.anthropic.com/v1/memory_stores/$MEMORY_STORE_ID/memories \
    -H 'Content-Type: application/json' \
    -H 'anthropic-version: 2026-10-21' \
    -H 'anthropic-beta: agent-memory-2026-07-22' \
    -H "Authorization: Bearer $ANTHROPIC_API_KEY" \
    -d '{"content": "Meeting notes", "path": "/projects/foo/notes.md"}'
```

`$MEMORY_STORE_ID` holds the store's `memstore_...` ID, and `$ANTHROPIC_API_KEY` goes in the `Authorization` header. The beta value in the `anthropic-beta` header is `agent-memory-2026-07-22`. The operation being called is Create a Memory.